`handleWebSocketEvent` is the message handler in the WebSocket example of the Zoom plugin's guide "Retrieve Meeting Details and Subscribe to Events". It switches on the message's `event` field, renamed `eventType`, and has cases for `meeting.started`, `meeting.ended`, `meeting.participant_joined` and `meeting.participant_left`. The meeting topic is read from `payload.object.topic` and the participant's name from `payload.object.participant.user_name`.

```javascript
const { event: eventType, payload } = event;

switch (eventType) {
  case 'meeting.started':
    console.log(`✅ Meeting started: ${payload.object.topic}`);
    break;
    
  case 'meeting.ended':
    console.log(`🏁 Meeting ended: ${payload.object.topic}`);
    trackedMeetings.delete(meetingId);
    break;
    
  case 'meeting.participant_joined':
    console.log(`👋 ${payload.object.participant.user_name} joined`);
    break;
    
  case 'meeting.participant_left':
    console.log(`👋 ${payload.object.participant.user_name} left`);
    break;
}
```